**Recipe: test gates for a harness that replays thinking blocks**

Use this when your application resends `thinking` blocks to a Claude API model with preserved thinking, such as Claude Opus 5.5 or Claude Haiku 5.5. On these models, altering the `system` prompt, the `tools` or earlier messages invalidates the thinking that follows the edit, and the conversation is said to break.

1. **Freeze real data.** If you have no eval, set aside 20-30 real conversations from your capture and keep the set fixed.
2. **Pick the cheapest judge that suits the workload.** For each conversation, diff against golden outputs, apply a short rubric, or run an automated checker.
3. **Write a runner.** It replays one configuration and prints the pass rate next to the share of conversations that break.
4. **Fix causes one at a time.** Give each cause its own diff, and note the break share and the first-break turn before and after. A fix that affects behavior also needs the eval to confirm quality, unless it is a safety fix.
5. **Add a CI replay.** Keep one multi-turn capture per traffic class, for example one for chat and one for tool-heavy agent runs. Replay each with `prefix_mismatch_behavior` set to `"error"`, which fails a request on a mismatch, so a newly introduced prefix edit turns the build red.
6. **Change production last.** The production value of `prefix_mismatch_behavior` is a separate diff that follows all the others. Apply it with explicit approval, and only once the replayed slice shows zero new drops for each cause you fixed.